**Q: Which Claude cert is for engineers, and what does it cover?**

A: Engineers building applications with Claude are the audience for Claude Certified Developer: Foundations. Anthropic announced it on July 23, 2026 as one of three new role-based credentials in the Claude Certification Program. According to Anthropic, it includes training in three areas: the Claude API, tool use and agent development. It is a separate credential from Claude Certified Architect: Foundations, which is for solution architects who design and build agent systems, and from Claude Certified Associate: Foundations, which validates practical, everyday use of Claude.